A veterinary clinic chain is retiring the private connection that let Claude check appointment slots, and its developer wants every token issued for that connection revoked. Her checklist has one line: "archive it."

That line is not enough. For an MCP tunnel in Claude Enterprise, archiving doesn't revoke tokens, so revocation comes first and is a separate action. It belongs to an Owner, meaning someone with the Owner or Primary Owner role in claude.ai.

The developer asks the Owner to open **Organization settings > Tunnels** (claude.ai/admin-settings/tunnels), go to the tunnel's page, and work through two lists, **Connect tokens** and **Setup tokens**. Each token has a three-dot menu, and the Owner selects **Revoke** there for every one. Archiving follows once all the tokens are revoked. It is permanent and disconnects the tunnel's clusters and hosts.